**My container just runs `ant beta:worker run`. I assumed the worker clones the session's Git repository itself, but the sandbox has no checkout and nothing failed. We're on a self-hosted Claude Managed Agents server.**

Cloning is the job of a wrapper script, `cma-with-repositories`, which fetches one session's repositories before the worker starts. A worker launched without it runs the session with no repository, and the client gets no error, which matches your symptoms. Install the release archive's `image-build/with-repositories.sh` and `image-build/with-egress.sh` as executables in `/usr/local/bin`, named `cma-with-repositories` and `cma-with-egress`, then start the worker like this:

```bash
cma-with-egress cma-with-repositories ant beta:worker run ...
```

You can leave the command alone if the image runs the archive's `kubernetes/sandbox/worker.sh`, which already starts the worker this way.